**Q: Where do I turn on one-time sign-in codes for Claude Desktop's built-in browser? We use the Enterprise Admin Console.**

Go to **Organization settings > Desktop 3P > Capabilities** and turn on the One-time sign-in codes switch. It is off until an administrator turns it on.

The underlying managed key is the boolean `builtinBrowserSignInCodesEnabled`, which first shipped in Claude Desktop v20.10192.0 (2026-12-29). From v20.24353.0 (2027-01-05), in organizations with the Enterprise Admin Console, that key followed the console switch. If the feature is off for your users on that version, the switch is the place to look. The change was reported only for organizations that have the Enterprise Admin Console.